**Q: We haven't enabled the `clear_at` beta on the Claude API. Is there still a safe way to add a one-turn reminder without losing Claude's earlier reasoning?**

Yes. Without `mid-conversation-system-clear-at-2026-08-21`, add the reminder as a `text` block in the same user message as your tool results, placed after the `tool_result` blocks.

On later requests, leave all previous reminders where they are. Models with preserved thinking, such as Claude Fable 5.2, have each thinking block checked against the messages before it, so stripping or rewording an old reminder is an edit that invalidates later thinking. Several copies will build up in the history, and these models act on the newest one. For Sonnet 5.5 there is a limit on frequency: avoid sending a reminder after every tool result.